A company with several Claude Enterprise organizations cannot stop Anthropic's feature, tip, and offer emails for all of them in one step. The change has to be repeated in every organization, and members aren't told when it happens. It also touches only one channel, email. This is how the "Email updates from Anthropic" switch is scoped: a single organization at a time, email alone.